**The two live dashboards in Claude for Manufacturing**

Claude for Manufacturing is a plugin in Anthropic's claude-plugins-official GitHub repository, made up of skills for plant work such as quoting, writing nonconformances and reporting the morning numbers. Its shared file `live-dashboard.md` sets apart two pages for special treatment. For each site there is an Operations dashboard and a Quality dashboard. Both are published to the Claude artifact store and then updated in place on every later run. The user does not receive a new copy each time to save over the previous one.

Each dashboard has a fixed title, a defined set of skills that publish it and one collection of records.

The Operations dashboard is titled `<Site>: Operations Command Center`. Only one skill publishes it, `morning-plant-pulse`. Its records are `pulse_days`, and their shape is set by `contracts/pulse-day-record.md`.

The Quality dashboard is titled `<Site>: Quality Register`. Two skills publish it directly, `ncr-writeup` and `root-cause-capa`. A third, `inspection-to-capa`, publishes it as a consequence of running those two. Its records are `ncrs`, defined in `contracts/quality-register-record.md`.

For a site named Fairview, the titles would read `Fairview: Operations Command Center` and `Fairview: Quality Register`.

The in-place treatment stops at these two pages. Any other command-center page that the plugin produces stays as `command-center.md` describes it, which is a page offered in the conversation together with its placement line. A Fairview user would therefore have two standing dashboards in the artifact store and would receive the remaining command-center pages within the conversation.